**`global.anthropic.claude-opus-4-6-v1` versus `us.anthropic.claude-opus-4-6-v1`**

These two IDs name Claude Opus 4.6 on Amazon Bedrock's `bedrock-runtime` endpoint with different routing. The first selects global cross-region inference, and the second selects the US regional endpoint (CRIS). In the Anthropic PHP, Ruby and Rust SDKs, the code that sends the message stays the same and only the ID changes, as in Ruby:

```ruby
message = client.messages.create(
  model: "global.anthropic.claude-opus-4-6-v1", # or "us.anthropic.claude-opus-4-6-v1"
  max_tokens: 256,
  messages: [{role: "user", content: "Hello, world"}]
)
```

Models numbered 4.6 or lower don't support API version `2026-10-21` on Bedrock, which the latest SDK sends by default, so either ID can return a 400 error on that version.